Linked billing (beta) sends spend alerts for third-party apps connected to a Claude Console organization. The organization's admins get one email when usage in an app reaches 80% of that app's monthly spend limit and a second email at 100%. There are two exceptions: a $0 limit, which refuses every request from the app, sends no email, and some organizations don't get these emails at all.